**Q: Can someone explain which level of MCP leadership handles which decisions?**

SEP-2148, the Model Context Protocol's Contributor Ladder created 2026-01-15, splits decisions across three levels. Day-to-day decisions within scope belong to Maintainers, Working Group (WG) Leads and Interest Group (IG) Facilitators.

Core Maintainers step in when something is escalated, when an issue is cross-cutting, or when their involvement is required, as it is for spec changes and Maintainer approval. The Lead Maintainer intervenes only on contested governance decisions or when Core Maintainers cannot reach consensus. This split follows the project's principle that decisions are made at the lowest appropriate level.